Time to first token (TTFT) is a performance metric for language models such as Claude. It measures how long the model takes, after receiving a prompt, to generate the first token of its output. A token is the smallest individual unit a model works with, such as a word or part of a word. A lower TTFT means that the model can begin its response sooner.